**How long a completed background subagent stays listed**

For 30 seconds after a background subagent completes in Claude Code, and for longer if you sent it a message, you can still find it labeled as done beneath anything in progress. Finishing doesn't close its detail view. A failed subagent or one you halted gets no such stay and drops off. The list that behaves this way is the one opened with `/tasks`.